# Review notes on a hill-climbing setup

The pull request under review adds an eval loop for a Claude-powered app that answers questions about screenshots. The loop runs the eval, proposes a change, and runs again. Four comments follow.

**Trace writer.** Screenshots are currently inlined as base64 strings in each trace. Please move them out. Embedded blobs make the files large and show up as noise when rendered. Each image or binary payload should be saved as a sidecar file.

**Placeholder fallback.** The alternative code path replaces every image with this:

```
<[binary: 12kB]>
```

That form is meant only for payloads nobody needs to keep, and these screenshots are the app's input. Put a markdown reference at the spot in the turn where the image appeared:

```
![](<path from flow root>)
```

Non-image files get a link. With references in place, the report shows thumbnails, and the analyzer (the subagent that reads transcripts and proposes changes) can still open the originals.

**Baseline run.** The script baselines only the train split, the cases whose transcripts get read, at one repetition, after applying a prompt tweak. All three choices need fixing. The baseline is the unmodified app, run over the entire eval set, at the rep count chosen for the project. Record it in both `baseline/` and `_state.json`.

**The "missing Summary tab" ticket.** This is expected behavior and can be closed. Either the full or the lite report builder may be pointed at the flow directory straight after the baseline. When the directory holds a single variant (only `baseline/`, or no `_state.json` yet), the full viewer displays Evals and Transcripts and auto-hides Summary. The tab appears when a second variant is there to compare.